`block-dangerous-rm`, an example rule in the hookify plugin (anthropics/claude-plugins-official on GitHub), watches `bash` events and tests them against a regular expression. The expression matches `rm`, then one or more whitespace characters, then `-rf`. When it matches, the rule's action is `block`. The relevant frontmatter lines are:

```yaml
event: bash
pattern: rm\s+-rf
action: block
```